**Q: SDK says my API key "shadows" profile discovery. Is something broken?**

Nothing is broken. When `ANTHROPIC_API_KEY` is set, the Anthropic Python SDK logs a one-shot notice that the key shadows profile and federation auto-discovery. The notice is expected whenever an API key is set, and it is harmless under `ant` CLI or workload-identity federation (WIF) authentication.

To keep it out of your output, raise the level of the SDK's credentials logger to `ERROR` before you create the client:

```python
import logging
from anthropic import Anthropic

logging.getLogger("anthropic.lib.credentials._auth").setLevel(logging.ERROR)
client = Anthropic()
```

The Claude Cookbook notebook that connects MongoDB Atlas to Claude Managed Agents (published June 22, 2026) does exactly this in its setup code.